A product manager complains that a license review came back with more flagged packages than he expected, and asks why the tool doesn't just assume the uncertain ones are fine.

The oss-review skill in the ip-legal plugin of Anthropic's claude-for-legal repository explains the asymmetry with two doors. Under-classifying open source license risk is a "one-way door": a ship decision made on a permissive-by-default assumption becomes a source-disclosure obligation or an injunction months later. By then the decision has already been acted on. Over-flagging is a "two-way door," because the attorney narrows the list in review.

So the skill has Claude accept a longer list of flags, which a lawyer can shorten, over a guess of "permissive." When a license cannot be confidently classified, it is marked "needs review."